Anthropic's access to a self-hosted Claude Managed Agents server is none: it can't reach the server or the server's log remotely. It also issues none of the credentials that the server accepts and holds none of them. The parties that connect to the server are your applications and your workers, the programs that pick up work and run the agent's shell and file tools in sandboxes. The server never connects to a worker.